A product manager at a meal-delivery service keeps a list of small tools and experiments he always wanted but never got engineering time for, and he asks where to begin with AI. Jess Yan, product manager for Claude Managed Agents, addresses product managers who have not yet built an agent at the end of "Product development in the agentic era": building one is where she would start that week. Her reasoning is that the experiments and tools they have always wished existed are "a single prompt and a few API calls away." She says that a year before writing, such work would have crawled along in cross-functional staffing requests, chaotic spreadsheets or half-baked concepts she never got to try. Her own method starts with loading the Managed Agents skill in Claude Code.